The frontend-design skill in anthropics/claude-plugins-official tells Claude to work in two passes. The first is brainstorming a short design plan from the client's brief, in the form of a compact token system with four parts. Color describes the core base palette as 4–6 named hex values. Type gives the typefaces and their roles. Layout presents a concept through one-sentence prose descriptions and ASCII wireframes, with alignment guidance such as left aligned, center aligned or justified. Principles state the high-level guidance for what makes the page unique.